**Locking customization in Claude Code with `strictPluginOnlyCustomization`**

Developers can extend Claude Code with skills, agents, hooks, and MCP servers, either for themselves or for a whole repository. An organization that wants to stop these additions from user and project sources sets `strictPluginOnlyCustomization`. The key belongs to the managed scope, meaning the settings that the organization deploys, and it can't be set in user, project, or local settings. It has no value by default, so a machine without the key has nothing locked.

Each kind of customization is called a surface, and there are four names: `"skills"`, `"agents"`, `"hooks"`, and `"mcp"`. The value `true` locks all of them. An array locks only the surfaces it names:

```json
{
  "strictPluginOnlyCustomization": ["skills", "hooks"]
}
```

Placed in `managed-settings.json`, this value locks skills and hooks, while agents and MCP servers remain unlocked.

One effect doesn't depend on which names are in the array. As soon as any surface is locked, Claude Code stops loading skills-directory plugins, which are the plugin folders that users keep under `~/.claude/skills/` or `.claude/skills/`. An administrator who locks only `"mcp"` therefore turns those plugin folders off as well.

The array is also tolerant of names that a client doesn't know. Claude Code skips an unrecognized surface name and doesn't fail the settings file because of it. Administrators can use this behavior during a rollout: a new surface name can go into the managed file before every client in the organization has updated.